Reauthentication is what a Managed Agents session on Claude Platform on AWS needs after running autonomously for 6 hours. Autonomous here means that the session has received no user events. Six hours is the maximum for such a stretch, and sending any user-role event lets the session continue. The limit is one of only three ways in which Managed Agents on this Anthropic-operated AWS service differs from the first-party Claude API.